**I keep hearing about an advisor "nudge." Is that an API parameter or a field on the tool definition?**

Neither: it's an ordinary user message that your own code appends. With the advisor tool (beta, header `advisor-tool-2026-03-01`), the executor model doing the task can consult a stronger advisor model. If it hasn't yet, you send a brief reminder to call the advisor before committing to an approach when the task has a non-obvious design decision or a failure mode still not ruled out. In Python:

```python
NUDGE_TEXT = (
    "You have not consulted the advisor yet. If the task has a non-obvious "
    "design decision or a failure mode you haven't ruled out, call advisor "
    "now before committing to an approach."
)
messages.append({"role": "user", "content": NUDGE_TEXT})
```

The technique targets Haiku executors. Leave it out for Opus executors, whose pass rates fell slightly in Anthropic's testing.